Draft copy for an e-commerce product-description generator promises: "Set a monthly limit and never pay a cent more." An engineer flags the line before launch, since the generator runs many Claude requests at the same time when a shop imports its catalog.

The engineer is right. The limit in question is the spend cap in Linked billing, the Claude Platform beta that bills an app's requests to a customer's Claude organization, and it isn't a hard ceiling. The request that crosses the cap is still served, and requests that are already running finish. The month's total can therefore end above the cap, and by more when many requests run at once.

More accurate copy says that new requests are refused after the cap is reached and that the total can exceed it. A shop with a firm budget can set the cap below that budget.